# Find the bug: a Claude agent that gives up on a big meeting

The Python loop below uses the Anthropic SDK and `claude-opus-5-6`. Its `run_tool` function raises `ValueError("Too many attendees (max 10)")` when an event has more than 10 guests. A user asks for an all-hands with 15 people and receives no useful answer. What is wrong?

```python
while response.stop_reason == "tool_use":
    tool_results = []
    for block in response.content:
        if block.type == "tool_use":
            try:
                result = run_tool(block.name, block.input)
                tool_results.append({"type": "tool_result", "tool_use_id": block.id,
                                     "content": json.dumps(result)})
            except Exception:
                raise SystemExit("tool failed")

    messages.append({"role": "assistant", "content": response.content})
    messages.append({"role": "user", "content": tool_results})
    response = client.messages.create(
        model="claude-opus-5-6", max_tokens=1024, tools=tools, messages=messages,
    )
```

## Solution

The `except` branch ends the program, so Claude never learns that the call failed. A rejected event, like a malformed date, should go back to Claude as a `tool_result` whose `is_error` field is true. Only that branch needs replacing:

```python
except Exception as exc:
    tool_results.append({"type": "tool_result", "tool_use_id": block.id,
                         "content": str(exc), "is_error": True})
```

Everything else was already correct. The loop condition, the assistant turn, the user turn carrying `tool_results` and the next `client.messages.create` call stay exactly as they are, and failed results share the list with successful ones.

## Result after the fix

With the exception text in view, the expected reply from `claude-opus-5-6` is: "I tried to schedule the all-hands but the calendar only allows 10 attendees per event. I can split this into two sessions, or you can let me know which 10 people to prioritize." The message named the limit, so the model could pass it on and propose alternatives.